Two export folders got merged by accident at a translation agency, and the combined file no longer says which Claude conversations ran on laptops and which ran in the cloud. The developer repairing it can read the answer from fields the Compliance API for Claude Enterprise already supplied.

The ID prefix separates the two session families. An ID beginning with `clls_`, such as `clls_01HxKpLmNoPqRsTuVwXyZaBc`, belongs to a local session on a user's machine, served under `/v1/compliance/apps/sessions/local`. An ID beginning with `cse_` belongs to a remote session in the cloud, served under `/v1/compliance/apps/sessions/remote`.

The `product_surface` field gives a second check, since remote sessions carry `cowork_remote`, `claude_tag` or `claude_projects`. Local session `id` values should be treated as opaque strings whose format might change without notice, so future exports are safer with the family stored in its own column.